The day after IT updated her laptop, Sophie found that Claude Code wouldn't start a session. Months earlier she had exported an API key in her shell profile and forgotten about it.

IT had added `forceLoginOrgUUID` to the computer's managed settings, which makes it follow the Enterprise Admin Console. On such a computer, Claude Code doesn't start a session that has `ANTHROPIC_API_KEY`, `ANTHROPIC_AUTH_TOKEN`, or `apiKeyHelper`. Sophie removes her key. If the managed settings themselves set `apiKeyHelper`, the admin removes it there too. A gateway configured on the console's **Connection** page doesn't need any of those keys.

If developers really need one of them, the admin names the organization in `allowedAdminConsoleOrgUUIDs` instead of `forceLoginOrgUUID`. That setting requires Claude Code 2.1.336 or later. Earlier versions ignore it, so the computer ignores the console.